**A yearly roadmap for a school-bus routing assistant**

Every spring, the two engineers behind a school-bus routing assistant write a twelve-month roadmap. Their backend calls `claude-fable-5`, and they need to know whether that model can carry them through the next school year or whether a migration belongs on the plan.

The Claude Platform "Model deprecations" page answers this. It lives at platform.claude.com/docs/en/about-claude/model-deprecations and gives the lifecycle status and retirement commitments for every Claude model, so Claude Fable 5 and any other Claude model in their code can be checked in one visit.

Claude Fable 5, released June 9, 2026, has the status Active (legacy), and its retirement is set for not sooner than June 9, 2027. It remains available, but Anthropic suggests that developers consider migrating to Claude Fable 5.2, the current Fable model.